**`ccr:session_id` and `jti` in audit records**

`ccr:session_id` is the session ID, in `cse_...` form, and `jti` is the unique token identifier in the JWT that Claude Code self-hosted environments (public beta, Team and Enterprise plans) supply through `CLAUDE_CODE_SESSION_ACCESS_TOKEN`. A service that exchanges this token for internal credentials should audit as the session by recording both claims next to the creator identity. With them in the record, an action can be traced back to one specific session.